The `oncall-handoff` report template in the claude-tag-oncall plugin (anthropics/claude-tag-plugins) has five sections: TL;DR, Open items, Incidents, Alerts and pages, and Notes for next oncall. Its writing rules say to drop any of them that would be empty and never to write "None" or "N/A". A report for a quiet window therefore has fewer than five sections.